**Our on-call team is looking at the Dynatrace plugin for Claude Code, and before we try it I'd love to know what ground its skills cover. Is there anything for incidents?**

There is. Incident response workflows are one of five areas covered by the Dynatrace observability skills in the plugin. The other four are DQL query patterns, application and infrastructure monitoring, log analysis and problem investigation. Monitoring therefore spans both applications and infrastructure. According to the plugin's listing in the Claude marketplace, these skills come with the Dynatrace MCP server, which gives Claude Code live access to the Dynatrace platform while you work through a problem or an incident.